Each time Lucía tweaks the script behind her custom bar in Claude Code, she opens a session and sends a message just to see whether the output looks right. She is a graduate student in computational biology, and the loop is eating into her afternoon.

A Claude Code status line script receives JSON session data on stdin and prints the text to display, so it can be tested without a session. Lucía can pipe mock JSON into it from her terminal:

```bash
echo '{"model":{"display_name":"Opus"},"workspace":{"current_dir":"/home/user/project"},"context_window":{"used_percentage":25},"session_id":"test-session-abc"}' | ./statusline.sh
```

The mock input supplies a model display name, a working directory, a context usage of 25 percent and a session ID. She reads what `statusline.sh` prints right in the terminal. Testing the script independently this way is also worth doing before configuring it for the first time.